A retail chain has written a plugin that helps Claude answer stock questions. The tooling team wants one group of store managers to try it before the rest of the company gets it.

A group installation setting in the Plugins API (Claude Enterprise organizations only) fits this trial. An installation setting controls who can use an organization-owned plugin, and it can target a single group. First find the group's ID, which begins with `rbac_group_`:

```
GET /v1/organizations/rbac_groups
```

Next, give that group its own setting, for example `auto_install`, putting the group's ID in place of `{target}`:

```
POST /v1/organizations/plugins/{plugin_id}/installation_settings/{target}
```

Leave the organization-wide value at `not_available`. As long as it stays there, the members of the pilot group are the only people who get the plugin.